# Config review: a sample gateway that turns away every Claude Tag token

A colleague deployed Anthropic's sample gateway (github.com/anthropics/claude-tag-wif-gateway-sample) for Claude Tag's **Federated agent access** and asked for a review of `config.yaml`. The gateway's logs show 401 for both requests from the **Connect a gateway** dialog's connection check.

**What the logs tell us.** The check posts twice to the bare gateway address, with an empty body and no path after the host. One request carries a token whose subject isn't our organization, and 401 or 403 is the right response to it. The other carries a token for our **Control subject** and needs a 2xx. Two 401s mean that the first request passed and the second failed.

**Comment 1: the control subject is missing.** The `principals` list has no entry for the **Control subject**. For a gateway that rejects all tokens, this is one of the usual explanations. Please add the **Control subject** as a `principals` entry and set this in the entry:

```yaml
allowed_services: []
```

**Comment 2: use our own organization ID.** The control-subject entry must contain the organization's real ID, so check the value when you add it.

**Comment 3: if it still rejects everything.** The other usual causes are a wrong issuer, a wrong audience, or a wrong key setting. Compare those three before rerunning the check.

**Comment 4: keep the first 401.** Don't fix the failure by loosening the subject check. The token with an outside subject must still be refused, or the check fails from the other side.